# How to restrict network access for Claude Code with managed settings

This procedure limits the hosts that Claude's shell commands can reach. It uses managed settings, the policy that a platform team deploys to Claude Code by mobile device management (MDM) or the admin console.

**Step 1. Deny the obvious routes.** In `permissions.deny`, list `"WebFetch"`, `"Bash(curl *)"` and `"Bash(wget *)"`. These rules block the WebFetch tool and the usual `curl` and `wget` commands. The same list can hold `"Read(.env*)"` and `"Read(./secrets/**)"`, which stop Claude's file tools, and by default sandboxed commands, from reading those files. Use `permissions.allow` for commands that should run unprompted, such as `"Bash(git *)"`.

**Step 2. Turn on the sandbox.** A deny on the WebFetch tool does nothing to stop a shell command from reaching the network. Inside the sandbox, a shell command has no direct route out, and every connection is checked against `allowedDomains`.

**Step 3. Lock the domain list.** By itself, `allowedDomains` merely skips the approval prompt for the hosts it names. An engineer could approve a different host or add one in their own settings. Set `allowManagedDomainsOnly` to `true` so that only the managed list counts and other hosts are refused without a prompt.

```json
{
  "permissions": {
    "deny": [
      "Read(.env*)", "Read(./secrets/**)",
      "WebFetch", "Bash(curl *)", "Bash(wget *)"
    ],
    "allow": ["Bash(git *)", "Bash(make test)"]
  },
  "sandbox": {
    "enabled": true,
    "network": {
      "allowedDomains": ["git.internal.example.com", "registry.npmjs.org"],
      "allowManagedDomainsOnly": true
    }
  }
}
```

**Step 4. Note what remains outside.** The sandbox applies to the shell commands Claude runs. Hooks and local MCP servers run outside it and need their own hook and MCP settings.